**Honest question before we migrate: what data do we gain from the Usage and Cost Analytics API over the legacy Usage and Cost API?**

On the cost side, the beta Analytics API shows the actual `service_tier`, where the legacy report showed only `standard` or `batch`. `amount` now has six decimal places, so `"123.45"` becomes `"123.450000"`, and a new `list_amount` field gives the cost at list prices.

On the usage side, code execution, which the legacy usage report omitted, appears as rows with `model: null`. Usage rows also gain `total_tokens`. Request counts are new as well: both endpoints include `requests`, though it's `null` on cost rows grouped by `cost_type` or `token_type`.